`state.md` and `result-so-far.md` are two files written while `/math-proof:siege`, the multi-agent skill of Anthropic's math-proof plugin for Claude Code, is running. The first, in the run folder, shows the current round. The second appears under a condition: if the judge sub-agent proves its goal and goes after a stronger one, the result already proved is copied to `result-so-far.md`.